**I'm new to skills and was browsing the internal-comms one in anthropics/skills. For a one-off company message, I assumed the general guide has Claude start drafting straight away and fix things afterwards. Is that right?**

No, the guide puts questions ahead of the draft. `general-comms.md`, the file in Anthropic's internal-comms skill for internal company messages outside 3P updates, newsletters and FAQs, lists four steps under "Before proceeding." Claude is told to ask the user about their target audience, understand the communication's purpose, clarify the desired tone, and confirm any specific formatting requirements. For tone, the guide gives four options in parentheses: formal, casual, urgent and informational. All four steps come before Claude proceeds with the writing.